Yusuf promotes evening courses for a community college. He wants a written analysis of last month's ads with suggestions, but he worries that handing the job to an agent means it might edit campaigns or post something on its own.

The Toffu plugin for Claude has a tool for this kind of handoff. send_message passes a task to the Toffu agent for analysis, reports and drafts. Toffu's marketplace listing sets out four things it cannot do: change ad accounts, publish content, send messages or edit Toffu settings. Despite its name, then, send_message is a way to give the agent work.

If the agent suggests altering one of Yusuf's campaigns, it returns the change as a draft. Applying it is left to him: a propose_* tool such as propose_change stores the change and returns a preview, and apply_change then runs that stored proposal.